Grab valued Anthropic's approach to problem-solving as well as Claude's performance, according to Anthropic's case study on Grab's Merchant AI Assistant. The collaboration extended past licensing technology and included architectural support and shared evaluation frameworks. Chris Collard, Product Manager at Grab, said: "Anthropic works alongside our teams to solve business challenges, making them a true strategic collaborator in our AI journey."